# Approval versus activation for Claude requests sent through a vendor

An application made from a software vendor's link can lead to two benefits. The data retention exemption lets Covered Models, the models that require data retention, run under the vendor's Legacy zero data retention (Legacy ZDR). Enterprise Frontier Safeguards (EFS), in beta, applies to the company's requests if the vendor supports it. Anthropic's approval alone switches on neither.

The Verification Portal, Anthropic's site for applying to programs, reports the decision in one of four ways, and three of them are approvals. **Approved** with **Finish setup** leads straight to setup. **You're approved** with **Set up organizations** means that the EFS terms aren't open to the company. **Setup isn't open for this organization yet** means that this particular organization can't accept the terms. The fourth, **Not eligible yet**, means that the application wasn't approved or that the approval ended.

The exemption is independent of the EFS terms. It has no terms to accept, so a company to which the EFS terms are closed can still receive it where Legacy ZDR applies. It requires a vendor that has Legacy ZDR and has completed its own steps with Anthropic, and it excludes Cyber Verification Program requests.

In both cases the vendor acts last. The exemption begins once the vendor moves the company's requests, so the company reports its approval and asks when the move is done. EFS begins when the vendor connects the company's bucket and key and turns the feature on in its product.

The approval also reaches beyond the vendor. Requests that the company sends to Anthropic itself fall under the same approval, and they're set up through the Finish setup steps on the main EFS apply page.